Passing 20 to a Plugins API list call and then iterating over more than 20 results is expected behavior in a Claude Enterprise integration. Where an SDK or the `ant` CLI retrieves further pages on its own, the number describes the size of a page, not the overall count. The parameter in question is `limit`; Java and Rust set it with `.limit()`, while C# and Go name it `Limit`.